**I thought the Expo connector for Claude exposed Expo Observe as one general query tool. Is that right, or is it split up?**

It is split up. Expo Observe is what the Expo connector uses to query errors, metrics, traces, sessions and events, and the connector lists separate tools for it, each with the `observe_` prefix:

- `observe_errors`
- `observe_error_breakdown`
- `observe_error_occurrences`
- `observe_events`
- `observe_event_names`
- `observe_metrics`
- `observe_metrics_summary`
- `observe_routes`
- `observe_session`
- `observe_span_names`

These tools go with the connector's observability feature, as described in its Claude marketplace listing.